**Refusing sessions whose repository grants host-wide writes**

A repository can open the whole runner host to writes by committing a file-tool allow rule that names no path, meaning just `"Write"`, `"Edit"` or `"NotebookEdit"` in `permissions.allow`. Avoid committing these for Claude Code self-hosted environments (public beta, Team and Enterprise plans). The runner has a check for them, the write-scope confine guard, which flags the session. Flagging can mean a log entry followed by the session continuing, or an outright refusal to spawn the session, and the refusal comes from `--confine-repo-settings enforce`.